`MessageCreateParams::builder()` assembles a Claude API message request in the Anthropic Rust SDK (beta). It offers one method per request parameter, such as `model()`, `max_tokens()` and `messages()`, and ends with `build()`. Required parameters are checked at compile time, so code that omits one doesn't compile.

```rust
let params = MessageCreateParams::builder()
    .model(Model::ClaudeOpus5_6)
    .max_tokens(1024)
    .messages([MessageParam::user("Hello, Claude")])
    .build();
```